Two reviewers who reach different conclusions about one Safety Case can't both be heard by Anthropic. Whichever response arrives first is the one that counts, whether it was sent over HTTP or delivered as a file, and it closes the case. When the second reviewer then submits a different valid response through the beta Safety Cases API, the request fails with status 400. Looking inside the error at `error.details.error_code` shows the reason: `case_closed`.